CloudFormation and Terraform report success differently when they run the setup file for Enterprise Frontier Safeguards (beta) customer-owned storage on Amazon S3, which you get from the Claude Console's **Connect storage** dialog.

| Tool | What a successful run shows |
| --- | --- |
| CloudFormation | `Successfully created/updated stack` and your stack's name |
| Terraform | `Apply complete!` and a list of outputs |

Terraform's outputs include the bucket's name, its region, and the KMS key's ARN.